Priya inherited a Model Context Protocol (MCP) server that summarizes research notes. It used to wander through an entire home directory, until a colleague added code that asks the client for a short list of folders. She wants to understand what that code relies on.

It uses MCP Roots, a standardized way for a client to expose filesystem "roots" to a server. A root marks a directory or file that the client considers relevant, so the server can concentrate its operations there. Servers can request the list from clients that support the feature. Roots serve as guidance only, and the protocol does not force the server to stay inside them. Priya should also know that Roots is deprecated as of protocol version `2026-07-28`; existing implementations SHOULD move to tool parameters, resource URIs, or server configuration.